Claude Tag stores eight kinds of data on Anthropic's side for each paired Slack workspace:

- Session transcripts
- Memory
- Routines, meaning scheduled and run-once tasks, with their instructions and run history
- Workspace and channel scopes, with their settings
- Bundles and connectors
- Account links between members' Slack and Claude accounts, with the tokens they use
- Published artifacts, which are pages a session published to claude.ai
- The app's installation credential, the token the Claude app uses to read and post in the workspace